`oauth.autoConnect` is a boolean in a Claude Desktop on 3P `managedMcpServers` entry that uses "Bring your own client" OAuth. It signs each person in to that remote MCP server without a press of the Connect button, provided the identity provider can complete the sign-in with no prompt. If it can't, the person presses Connect. The identity provider account has to carry the user name or email address that the person has in Claude. When the attempt fails, `main.log` gives the reason.